Input that is already in the prompt cache bills far below ordinary input on the Claude API, at only a small fraction of the base input price. How small depends on the model, which means a figure remembered from one Claude model cannot be assumed for another. The price in question is the cache-read rate. When estimating what caching would save, look it up for the model in use on Anthropic's Pricing page.